**Q: My Claude Code session crashed while it was in a worktree. Will `claude --continue` from the repo root find it, or pick some older conversation?**

By default, `--continue` picks the most recent session recorded under the directory you start from. On Claude Code v2.1.359 or later, in interactive mode, it can also pick a more recent session that started in that directory and crashed in a worktree under `.claude/worktrees/`.

So if your session started at the repo root, the worktree is under `.claude/worktrees/`, and you run `claude --continue` interactively on v2.1.359 or later, it can find the crashed session. That extra lookup applies only to interactive mode on those versions. To choose a specific session instead, use `--resume` from the main checkout.